During a design review, a bank's application security analyst asks what secret picks up jobs, what secret ends up inside the box where the agent works, and how it gets there.

The openshell-policy design in anthropics/claude-quickstarts uses two credentials for this when running Claude Managed Agents sessions in NVIDIA OpenShell sandboxes. The environment key is held by the poller and the first lines of `on-work.sh`. It can claim any session queued to the worker environment, and it never reaches a sandbox.

The session token, also called the worker token, is narrower. It goes to one sandbox's worker over stdin, and the dispatcher hook's `admit` step holds it briefly to read the session's agent. It grants that session's routes for a short time. It never reaches files, arguments, environment variables or the stored sandbox definition.